**Q: How does the design step in Claude for Manufacturing's quoting chain build its model, and what if Fusion isn't available?**

Step 7 of the `rfq-to-quote` skill builds an internal estimating model according to each line's geometry path:

- C2: from the drawing.
- B: from a prior part's model saved as new. The prior model is never overwritten.
- A: from text specs, as a ROM (rough order of magnitude) only, never a firm quote.
- C1: from a STEP file, treated as unverified.

An integrity check runs before and after every CAD step. If Autodesk Fusion is missing, the skill uses hand-entered features or no design step, labelled as such, and does not stop at step 7.